Getting tagged only when a CI check fails is something a user can request from Claude in a channel thread. Claude watches the pull request, reports every CI result in the thread and reserves the tag for failures. Following a pull request in this way is a Claude Tag capability, and it works for any author's pull request, not just for those that Claude opened.